**Follow-up actions in the Zoom plugin's webhook handler**

The webhook handler example in the partner-built Zoom plugin (anthropics/knowledge-work-plugins) suggests, in code comments, what to do after each of three Zoom events. On `meeting.started` it proposes triggering a recording or sending notifications. On `meeting.ended` it proposes processing analytics or downloading recordings. On `recording.completed` it proposes downloading the recording and refers to `recording-pipeline.md`. Each case logs the meeting topic and leaves the action to be written.

```javascript
case 'meeting.ended':
  console.log(`Meeting ended: ${payload.object.topic}`);
  // Process analytics, download recordings, etc.
  break;
```